EFS regions are groups of endpoints. Under Enterprise Frontier Safeguards (EFS, beta) on Claude models on Google Cloud (Google managed), a platform needs a separate Cloud Storage bucket, in a set location, for every region it uses.

| Region | Endpoints | Where the bucket goes |
| --- | --- | --- |
| `us` | US multi-region | `us-west3` |
| `eu` | EU multi-region | `europe-west4` |
| `global` | Global | `us-east4` |

Bucket names have to be globally unique. After creation, neither the name nor the location can be changed.